**I'm new to the Claude API and I'm reading some code a colleague wrote for MCP tunnels. Which call returns all of an organization's tunnels, and which one fetches just a single tunnel?**

Both are GET requests in the Claude API's organization MCP Tunnels group, and both are marked Deprecated. List Tunnels uses the bare collection path, while Get Tunnel appends the tunnel's identifier:

```
GET /v1/organizations/tunnels
GET /v1/organizations/tunnels/{tunnel_id}
```

The first line is List Tunnels. The second is Get Tunnel, where `{tunnel_id}` is a placeholder for the ID of the tunnel you want. When you read your colleague's code, a GET whose path ends at `tunnels` is the listing call, and one whose path ends with the ID after `tunnels/` is the single-tunnel lookup.